**Q: I'm porting a full-page Zoom meeting integration to the embedded version. I assume my `inMeetingServiceListener()` calls carry over unchanged?**

They don't carry over. In the Zoom Meeting SDK for Web, `inMeetingServiceListener()` is how Client View, the full-page option built on the global `ZoomMtg` object, handles events. Component View, the embeddable option whose client comes from `ZoomMtgEmbedded.createClient()`, handles events with `on()` and `off()` instead. The zoom-meeting-sdk-web skill in the partner-built Zoom plugin lists event handling among the differences between the two views, which it describes as completely different APIs. Your event code has to be rewritten around `on()` and `off()` as part of the port.